At the end of term, a chemistry teacher faces a pile of quick notes on his Mac. Some need marking as important, some should be put away, and some are junk. He wants to know whether an AI assistant has any means of helping with the sorting.

Those notes are in the Drafts app, for which the Claude marketplace lists a plugin named Drafts. The plugin is a Model Context Protocol (MCP) server, a source of callable tools for AI assistants, and it interacts with Drafts on macOS through AppleScript. Four entries in its tool list fit his cleanup:

- `drafts_flag`
- `drafts_archive`
- `drafts_inbox`
- `drafts_trash`

Their names point to flagging, archiving, the inbox and the trash. The teacher can get the plugin through the "Add to Claude" link on its listing.